# How to Pick Scopes for Managing a Zoom Room in Zoom Phone

These steps follow the granular OAuth scopes reference in the Zoom plugin, a partner-built Claude plugin in Anthropic's knowledge-work-plugins repository. The reference maps Zoom API endpoints to scopes, and one rule covers the whole Zoom Rooms group under Zoom Phone: every endpoint is listed only with an `:admin` or a `:master` suffix. No unsuffixed scope exists in that group. The steps show the `:admin` form, and each has a matching `:master` form.

1. **Find rooms to add.** "List Zoom Rooms without Zoom Phone assignment" takes `phone:read:list_rooms:admin`. The same scope covers "List Zoom Rooms under Zoom Phone license".
2. **Add the room.** "Add a Zoom Room to a Zoom Phone" takes `phone:write:room:admin`.
3. **Assign a calling plan and numbers.** Calling plans take `phone:write:room_calling_plan:admin`, and phone numbers take `phone:write:room_phone_number:admin`.
4. **Check or change the room.** Getting a room under a Zoom Phone license takes `phone:read:room:admin`, and updating it takes `phone:update:room:admin`.
5. **Undo assignments.** Removing a phone number takes `phone:delete:room_phone_number:admin`, and removing a calling plan takes `phone:delete:room_calling_plan:admin`.
6. **Remove the room.** Taking a room out of a Zoom Phone account takes `phone:delete:room:admin`.

An app that performs all six steps with the `:admin` forms would use this set:

```
phone:read:list_rooms:admin
phone:write:room:admin
phone:write:room_calling_plan:admin
phone:write:room_phone_number:admin
phone:read:room:admin
phone:update:room:admin
phone:delete:room_phone_number:admin
phone:delete:room_calling_plan:admin
phone:delete:room:admin
```